A developer runs a recipe assistant on the Claude API, and users complain that meal plans take too long to appear. Her first instinct is to script a few hundred test requests and time them, which would cost money before she knows what to look for.

There are three places to learn where the time goes, and she should take them cheapest first. The application's own timing logs come first, because reading them is unbilled. Next is the application's code, also unbilled: the part that builds requests and the agent loop, meaning the cycle of model calls and tool calls that completes a task. A timed baseline run, which measures the current setup with real API calls, comes last because it is billed. From that evidence she names the largest part of the wait.